Planning to log or annotate an application's requests to the Claude Managed Agents API starts with a platform check. The Anthropic SDK feature for this job, SDK middleware, works with Managed Agents in beta on Claude Models on Google Cloud (Anthropic managed), Claude Platform on AWS and the Claude API. The choice of model doesn't restrict it, since all models are covered. On Google Cloud, the beta applies to the Anthropic managed offering, while the Google managed offering lists middleware for the Messages API only. Model calls made inside the agent's loop stay outside the middleware's view.